**Q: Cost log format for the post-parity step?**

The post-parity burndown prompt in Anthropic's Claude Code Migration Kit (`prompts/06-post-parity.md`) has Claude append one timestamped line for the step to `migration/cost-log.tsv`. If the file is absent, Claude creates it with this tab-separated header:

```
step\ttimestamp\twall_clock_min\ttokens\tsubagents\tmodel
```

Rows are plain tab-separated values with no `key=` prefixes. Real values go in where they are available, and `unknown` goes in where they are not. The prompt gives this as a valid row:

```
3	2026-06-11T14:02Z	21	2035336	35	claude-sonnet-4-6
```

The step number and values will differ from run to run, but the format stays the same.